**An editor wants to cut the second sentence**

A print shop's order assistant, running on `claude-opus-4-8`, has a package for handling customers' PDF files. A teammate reviewing its two-sentence summary calls the second sentence redundant and suggests trimming it.

The package is an Agent Skill, and the summary is the `description` field of its YAML frontmatter:

```yaml
---
name: pdf-processing
description: Extract text and tables from PDF files, fill forms, merge documents. Use when working with PDF files or when the user mentions PDFs, forms, or document extraction.
---
```

`claude-opus-4-8` matches each request against the `description` when determining whether to trigger the Skill, so the field must say both what the Skill does and when to use it. The first sentence covers the what: extracting, filling, and merging. The second covers the when: PDF files, forms, or document extraction. Cutting it would remove a required half, so both sentences stay.